Someone who wants Spanish real estate market data, listings or demographics through Claude needs to know how to ask Fragua Data Spain for them. The Fragua Data Spain plugin, which draws on Fragua by Atlas Real Estate Analytics, includes a skill on how to make those requests. Its name is get-started, and it sits beside the plugin's other skill, fragua-data-spain-governance.